An orchestrator, in Claude Platform's orchestrator-worker pattern, is the model that delegates. It hands bulk work to worker models, and those workers are the lower-cost part of the system. Because the high-volume portion of the job runs on the cheaper models, the design fits the goal of a multimodel strategy: pairing a lower-cost model with a frontier model so that most tokens are billed at the lower rate. The executor-advisor pattern, where hard decisions are escalated to an advisor, is the other common option.